Priya administers Claude for a logistics company on an Enterprise plan. Warehouse supervisors keep asking why GitHub shows up among the tools Claude can reach, since only engineers use it. She would like each group to see a shorter, relevant list.

Roles control this on Claude Enterprise plans. Connectors are what give Claude access to tools such as GitHub, Slack, Google Drive or Salesforce, and which ones a person sees depends on the kind of role they hold:

- A user on a custom role sees only the connectors their roles include.
- A user on a built-in role sees every connector enabled org-wide.

Priya can put the supervisors on a custom role that includes only the connectors they need. Anyone she leaves on a built-in role will continue to see GitHub for as long as it is enabled org-wide.